**Less room and fewer hits than expected**

Two symptoms can surprise a developer on Claude Platform: a conversation uses more of the context window than its visible text suggests, and cached prompts stop being reused. Both are worth checking against thinking, Claude's reasoning step before an answer. Reasoning takes up context window space even though a response shows only a summary of it or nothing, and the prompt cache can be invalidated in requests where thinking is used. The response field `usage.output_tokens_details.thinking_tokens` reports how many output tokens went to reasoning.